**How much will it cost to run Anthropic's latency optimization notebook, and should I expect the same numbers it shows?**

Running the Claude Cookbook notebook "Latency Optimization on the Claude API" from top to bottom costs about $20 in API credits. For that reason, Anthropic recommends running cells live only when you want to experiment with the inputs. The notebook's folder includes logged runs in `results/`.

Don't count on matching its numbers. Latency changes with service conditions, so results may not replicate from run to run. Variables beyond the API levers also affect latency, and the notebook lists them under its Limitations heading.